**The seating chart assistant asks who is getting married**

Three hundred messages into a wedding plan, the assistant greets the couple like strangers, although every request returned success. The app runs message threads on the Claude API with threshold compaction (beta headers `message-threads-2026-08-12` and `compact-2026-01-12`) and starts a new thread from each `compaction` block, the summary written at the token trigger.

This time the block's `content` was `null`. The API ignores such a block without an error, so the new thread holds none of the conversation. A request carrying the `compact-2026-09-04` beta header gets a 400 error instead.

Guard the create request in Python:

```python
block = next((b for b in response.content if b.type == "compaction"), None)
can_start_thread = block is not None and block.content is not None
```

With `null` content, resend the request, send the full conversation without `thread`, or write a summary yourself when no async tool call is running.